Suppose a platform turns on Enterprise Frontier Safeguards (EFS) in one workspace and expects records of Anthropic personnel's data access from all its workspaces. On Claude Platform, Claude Platform on AWS, and Claude Models on Google Cloud (Anthropic managed), the remaining workspaces stay without records unless the organization already has the feature enabled organization-wide. Coverage is limited to the single triggering workspace because that is how Access Transparency, a Compliance API record, is scoped for EFS platforms.